**Which credential manages an organization's service accounts?**

An administrator who wants to create, inspect, change or archive service accounts through the Claude API cannot do it with an Admin API key, because those keys are refused for this work. The credential that succeeds is an OAuth access token scoped to `org:admin`. There are two ways to get one: run `ant auth login --scope org:admin`, or use a workload identity federation rule. This requirement applies to every service account endpoint among the Claude API's Organization endpoints, and the guide "Manage WIF with the Admin API" is the related reference.